The Removed state in SEP-2596 (created 2026-04-17) describes the Model Context Protocol (MCP) specification, and it does not force a matching change in every SDK release. Removal does not oblige an SDK to drop the feature from releases that continue to support an earlier revision in which the feature was Active or Deprecated. When the SDK drops it is governed by that SDK's own revision-support policy.